**Q: Is there a Claude model aimed at security or biology research, and can I just drop its name into a Messages API request?**

The Mythos models target that work, and access conditions apply. In the `model` parameter of the Claude Messages API, `claude-mythos-5-2` is built for the most demanding cybersecurity and life sciences research and is available through verification programs. Anthropic describes `claude-mythos-5-1` as its most capable model for cybersecurity and biology research, available through trusted access programs. A third value, `claude-mythos-5`, is also for cybersecurity and biology research. Plan on going through the relevant program to use `claude-mythos-5-2` or `claude-mythos-5-1`.